**I've seen `cache_control` in two spots in Ruby code for the Claude API: inside a content block, and directly among the arguments to `messages.create`. Is one of them wrong?**

Both are valid, and they differ in who chooses the position of the prompt cache marker. Inside a block, you place it by hand. As a top-level `cache_control:` argument on `messages.create`, it is placed automatically on the last cacheable block.

```ruby
# By hand, on a specific block
system_: [
  { type: "text", text: long_system_prompt, cache_control: { type: "ephemeral" } }
]

# Automatic, as a top-level argument to messages.create
cache_control: { type: "ephemeral" }
```

With either form in the Anthropic Ruby SDK, `message.usage.cache_creation_input_tokens` and `message.usage.cache_read_input_tokens` let you verify hits.